The `study-plan` skill in Anthropic's claude-for-legal Law Student plugin holds that a plan is "opinion, not doctrine", and it tells Claude to state clearly what is an estimate. Time-per-topic figures are general guidance based on typical commercial prep-course weightings, so they are to be flagged as estimates: the student's real pace will differ. Subject weightings are handled differently. They are derived from the student's own reported weak subjects and session history, and the skill marks them as confident.